**I'm new to this. Should I glue my instructions and my transcript together into one message for Claude, or chop the transcript up?**

The Claude Cookbook's Deepgram notebook (April 10, 2024), which turns a transcript into interview questions with the Anthropic Python SDK, does neither. It puts the entire transcript into one user message and keeps the task description in the separate `system` parameter:

```python
formatted_messages = [{"role": "user", "content": message_text}]

response = client.messages.create(
    model="claude-opus-5-5",
    max_tokens=1000,
    system="Your task is to generate a series of thoughtful, open-ended questions...",
    messages=formatted_messages,
)
```

Here `client` is an `anthropic.Anthropic` instance, `message_text` holds the full transcript string, and the system prompt is shortened. The user turn contains the material to work from, while `system` says what Claude should do with it.